**Making a chat instruction last through compaction in Claude Code**

An instruction that you typed only into the chat can vanish when the session is compacted. Writing it into CLAUDE.md, Claude Code's file of persistent instructions, keeps it in place. If the missing instruction is already written in a file, that file is one that loads on demand, for example a subdirectory's CLAUDE.md, and it simply hasn't been reloaded so far. These two causes account for instructions that go missing after `/compact`.